**Q: My understanding is that the judge in `/math-proof:siege` reloads its context files before it looks at any new worker answers. Is that the intended order?**

A: Yes. The siege skill of the math-proof plugin gives its judge, the sub-agent that writes each round's questions, a plan brief that fixes the reading order. The judge first reads the problem, its own running notes, the running summary, the claims ledger and the index of query statuses. In the run directory DIR these are `problem.md`, `notes.md`, `summary.md`, `ledger.md` and `index.md`. Only after those does it turn to the previous round's result files, which hold what the workers wrote. The brief also says how to read them: "each file once, in full."